**Q: New to Claude Platform. People keep saying "just lower the effort." What is effort, and what do I lose?**

Effort controls how many tokens Claude spends on a response. Lowering it gives up depth in return for speed and lower cost, and you keep the same model.

It matters most alongside thinking, the reasoning that Claude does before answering, because effort changes how readily and how deeply Claude thinks, and all thinking is billed as output tokens. Lower it when routine requests cost too much or take too long, or when long thinking uses all of `max_tokens` before the answer starts. Raise it when answers are shallow. In Managed Agents, you set effort on the agent's model.